A marketing operations specialist built a slash command for a Claude Code plugin that processes data. Two projects need the processing done differently, and she would rather not keep two versions of the command.

The plugin-settings skill in Anthropic's plugin-dev toolkit shows that a command can read the plugin's `.local.md` settings file to customize its behavior. Its example command declares the Read and Bash tools and lists the steps:

```markdown
---
description: Process data with plugin
allowed-tools: ["Read", "Bash"]
---

# Process Command

Steps:
1. Check if settings exist at `.claude/my-plugin.local.md`
2. Read configuration using Read tool
3. Parse YAML frontmatter to extract settings
4. Apply settings to processing logic
5. Execute with configured behavior
```

The YAML frontmatter is the settings block between `---` lines at the top of the file. Because the file is per project, each project supplies its own values to the same command.